An administrator who wants a managed stdio MCP server to receive its environment variables from a program can supply a helper executable for that purpose. Claude Desktop gained this ability for third-party (3P) deployments on 2026-07-14, in v1.21459.0. It is configured under `managedMcpServers`, through two subfields that the release introduced: `envHelper` and `envHelperTtlSec`.